Valuecase MCP is the connection behind the Valuecase App on the Claude marketplace. It links Claude to a user's Valuecase workspace. Once that link is in place, the listing says, the user can do three things with digital sales rooms and onboarding spaces: create them, manage them and monitor them. All three happen directly from the conversation with Claude.